**`"settings": null` on the RBAC group default endpoint**

`"settings": null` is the body value that clears the RBAC group default Claude Code managed settings. It is sent to `POST /v1/organizations/claude_code/managed_settings/rbac_group_default`, the same Claude API endpoint that sets or replaces those defaults when given a JSON object. The endpoint is in beta, serves Claude Enterprise organizations only, and requires the header `anthropic-beta: ce-claude-code-managed-settings-2026-10-06`.

```json
{
  "settings": null
}
```